**`alwaysStartWithDefaultModel` in Claude Desktop on 3P**

`alwaysStartWithDefaultModel`, shown in the app as "Always start with the default model", is a boolean managed-configuration key for Claude Desktop on 3P (third-party), available since version 2.110.0. When it is on, each new conversation or task starts on the default model and the default effort level, not on what the user last chose. The key sets only the starting point, and users can change both the model and the effort afterward.

```json
{"alwaysStartWithDefaultModel": true}
```